**Q: My Claude Tag Create Bundle call timed out. Since I'm sending the same `display_name`, retrying should just hand back the existing Bundle, shouldn't it?**

No. Two Bundles can have the same `display_name`, so sending the Create Bundle request in Anthropic's beta API again creates a second Bundle. After a timeout or a 5xx error, wait briefly, then list the organization's Bundles before you send the request again.

```
POST /v1/organizations/claude_tag/bundles
GET /v1/organizations/claude_tag/bundles
```

The first line is Create Bundle and the second is List Bundles. The list is ordered newest first by `created_at`, which helps you check whether your earlier request created the Bundle.